**Deployer scenarios and builder scenarios compared: the ai-governance-legal cold-start interview**

An AI use case registry records which uses of AI a company allows. The cold-start-interview skill of the ai-governance-legal plugin (in Anthropic's claude-for-legal repository) calls it "the equivalent of the DPA playbook for AI governance," DPA meaning data processing agreement. According to the skill, most teams have implicit red lines but rarely write them down. When the user has no document to share, Claude draws the registry out in conversation by offering scenarios, and the user rates each as a yes, a conditional yes or a hard no.

The scenarios are tailored to whether the company deploys AI internally or builds it into products.

| Deployers / internal use | Builders / product AI |
|---|---|
| HR screens resumes with AI before a recruiter looks at them | A PM adds personalized content recommendations based on user behavior |
| A manager summarizes performance review notes with AI before writing their own | A product team scores leads with AI to prioritize sales outreach |
| Customer support drafts responses that a human reviews and sends | A feature makes automated decisions without human review in the loop |
| Finance flags anomalies in expense reports | |
| Legal first-drafts NDAs with an AI assistant | |

The last builder scenario adds its own question: "What triggers a review requirement?"

Both profiles produce the same kind of record. Every use case is captured as approved, conditional or never. A conditional entry notes what it takes, which may be a privacy review, an impact assessment, legal sign-off, a specific vendor only, a human-in-the-loop requirement or disclosure to affected parties. A never entry notes the reason for the hard no, such as a specific regulation, company policy or a past incident.